Kwame maintains an inventory script at an agricultural software firm. It loops over old pairs of workspace and bot IDs, and some lookups now fail with two different status codes. He has been lumping both into one generic error message.

The script calls the Claude API's Get Service Account Workspace Member endpoint, `GET /v1/organizations/workspaces/{workspace_id}/service_accounts/{service_account_id}`, which retrieves a service account's membership in a workspace. Archiving affects the response differently depending on what was archived. When the workspace is archived, the endpoint answers with 400. When the service account is archived, it answers with 404.

With that distinction, Kwame can split his error handling: on a 400 he checks whether the workspace has been archived, and on a 404 whether the service account has. The script authenticates with an OAuth access token carrying the `org:admin` scope, as Admin API keys are not accepted.